`run_conversation_loop()` is a Python helper in `demo_helpers.py`, part of the Claude Cookbook notebook on memory and context management. It manages the API conversation loop. The function calls Claude's API with the memory tool enabled (the tool that lets Claude store notes as files under `/memories`), executes the memory operations that Claude requests, repeats until Claude stops using tools, and returns the final response.

```python
from memory_demo.demo_helpers import run_conversation_loop
```